Rough notes about a campaign are enough to start with when the goal is a formatted brief. You give the notes to Claude, leave the work with it, and later review the formatted document it has prepared. Among the example tasks offered for Claude Cowork, this one goes by the name of building a campaign brief.